A backend engineer is sketching storage for a chat bot that finds pictures. He needs to remember who each person is, keep their settings, and log what they searched for and when. How few tables can do that?

Zoom's `unsplash-chatbot` sample, an image search bot for Zoom Team Chat, uses two. The Zoom plugin's Team Chat samples reference shows the schema:

```sql
CREATE TABLE users (
  id INTEGER PRIMARY KEY,
  zoom_user_id TEXT UNIQUE,
  preferences TEXT
);

CREATE TABLE searches (
  id INTEGER PRIMARY KEY,
  user_id INTEGER,
  query TEXT,
  timestamp DATETIME DEFAULT CURRENT_TIMESTAMP,
  FOREIGN KEY (user_id) REFERENCES users(id)
);
```

The `users` table keeps one row per Zoom user, because `zoom_user_id` is unique, and stores `preferences` as text. Each row in `searches` links to a user through the `user_id` foreign key, holds the `query`, and gets its `timestamp` by default from `CURRENT_TIMESTAMP`.